**Why a Foundry install of Claude Desktop asks for consent after updating**

A one-time consent prompt appears after updating to Claude Desktop v2.2553.0 (2026-09-17) on Foundry installs whose bootstrap URL, the address serving remote configuration, was entered by the user. Refusing closes the app. Versions before this one took the served value silently. Bootstrap URLs that device management sets, or that `trustBootstrapDelivery: true` covers, never trigger it, and nothing changed for values pushed by MDM. The cause was that the required resource name, `inferenceFoundryResource`, joined `inferenceFoundryBaseUrl` and the other providers' endpoint settings in needing the user's consent (`consentRequired`).